**Which details come with a recorded security status?**

A board-game marketplace has a two-person platform team, and one of them jots the date and his name in a notebook whenever he marks a security check in claude.ai. He assumes that only the status is saved.

More than the status is stored. Marking a control on the Security posture page creates an attestation, a record of how the organization stands on that control, and the fields Anthropic stores for it include:

* the control itself
* a value of Completed, Accepted risk, or Failed
* when the attestation was made, plus an end date if there is one
* the account of the person who attested

In some cases the fields also hold a copy of the current value of an automatic or information-only control, captured when the person attested. The date and identity in his notebook are already among those fields.